**Q: anthropic-sdk-php review rules: how are CLAUDE.md violations, unlisted API additions and feature-off changes treated?**

All three are reported as Important, alongside functional bugs, under REVIEW.md, the review instructions in the anthropics/anthropic-sdk-php repository:

- **A violation of the repository's `CLAUDE.md`.** The reviewer must quote the rule that was broken.
- **An unlisted public addition.** This is a new public name, parameter or option that the pull request (PR) description does not list.
- **A change that outlives its switch.** This is a behavior change that still applies with the PR's feature switched off.

For a PR author, that means naming every new public name, parameter and option in the description, and checking that behavior stays as it was when the feature is off.